**Counting from zero**

A developer of a parking garage operations bot gets a rejection and opens the second message in the conversation, where everything looks fine. The bot uses async tools on the Claude Messages API to poll gate controllers, and the error read:

```text
messages.2.content.0: a `tool_result` can set `status: "running"`, or follow an earlier result of the same call, only when the call's tool is a custom tool that the request defines.
```

The developer was one message short. Most async tool error messages begin with the path of the block or field at fault, and the indexes start at zero. Here `messages.2` is the third message and `content.0` is its first block. Walking that path through the request body leads to the offending `tool_result`. Some messages have no leading path, so any code that extracts it should handle that case too.